**Borrowing search code from a fraud example**

Ingrid builds a parts-catalog assistant for a machinery dealer on Claude Managed Agents, with the catalog stored in MongoDB Atlas. Mechanics sometimes type an exact part name, sometimes describe the part loosely, and sometimes ask what connects to what. Her single keyword query handles only the first case.

She has nothing to do with fraud, but the Claude Cookbook recipe "Fraud Review Agent with MongoDB Atlas and Claude Managed Agents" (June 2026) is still worth opening. It presents four retrieval patterns as liftable building blocks, meant to be taken into another project:

- vector search
- full-text search
- reciprocal rank fusion, which merges ranked result lists
- `$graphLookup`, for following linked records

Ingrid can lift vector and full-text search, combine their rankings with reciprocal rank fusion, and use `$graphLookup` for questions about related parts.